**How do I find out whether our hand-rolled history code breaks on Claude Mythos 5.2 before production does?**

Test it against `claude-mythos-5-2`. On that model, a request that changes `system`, `tools`, or earlier messages mid-conversation and then sends thinking blocks back fails the prefix check with a 400 error. On Amazon Bedrock, this is a breaking change from Claude Mythos 5.1.

If your code builds the `messages` array itself, run a session with the `thinking-binding-controls-2026-08-01` beta header and `prefix_mismatch_behavior: "drop_block"`, log `input_transformations`, and fix every `prefix_binding_mismatch` entry. The lasting fix is append-only history: add new turns at the end and leave earlier ones untouched. Append-only history also keeps the prompt cache warm.